Volunteers around the world send pull requests from forks to a public-transit timetable project. One workflow in that repository is meant to administer the project's Claude organization, and a maintainer proposes trusting the whole repository to keep things simple.

On Claude Platform, a Workload Identity Federation (WIF) rule decides which workload identities qualify through `subject_prefix`, which is an exact match unless it ends in `*`. The proposed value `repo:my-org/my-repo:*` ends in a wildcard, so it also matches `pull_request` runs, including those triggered from forks. On a rule with the `org:admin` scope, anyone able to open a pull request against the repository could mint a token with access to the whole organization.

For GitHub Actions, the maintainers should pin the subject to a protected branch:

```
repo:my-org/my-repo:ref:refs/heads/main
```

Without a trailing `*`, only that exact subject matches. The `org:admin` rule itself is created in the Claude Console.